The "Share" button lets a user on a Claude Team or Enterprise plan share a skill they created, but it doesn't always appear. An owner must first go to Organization settings > Plugins & skills, click the "Policy" tab, and enable at least one of the sharing toggles. Organizations that use custom roles add a second condition: the user's role needs the "Share skills with groups" capability enabled.